**Earlier settings still active after a settings request**

If a request to change settings was sent to Claude Code and the old values still apply, invalid settings in that request can explain it, because Claude Code does not apply such a request partially. This is how `applyFlagSettings()` behaves, and its error begins `apply_flag_settings: nothing in this request was applied and earlier settings stay in force`. To recover, resend the request once each invalid setting has been fixed or taken out.